Two paths stay out of a StockPilot workshop solution commit: `evals/reports/` and `.stockpilot_ids.json`. Two other mistakes are also ruled out during submission. One is opening the pull request while the attendee has yet to see both the diff and the body text. The other is dropping the feedback questions for the sake of speed, since gathering that feedback is the point. All three prohibitions are addressed to Claude in the `submit-solution` skill of anthropics/cwc-workshops.